**We tightened our Content-Security-Policy and now the Zoom Meeting SDK Web reports "Failed to load WebAssembly module". My guess is the CSP is the culprit. Am I on the right track?**

You are. The Meeting SDK Web troubleshooting guide in the partner-built Zoom plugin (anthropics/knowledge-work-plugins) gives the cause of "Failed to load WebAssembly module" as the Content-Security-Policy (CSP) blocking the WebAssembly (WASM) files. The fix goes in the `script-src` directive: add either `wasm-unsafe-eval` or `unsafe-eval`. The guide's example uses the first of the two, with the trailing dots standing for the rest of your script sources:

```
script-src 'self' 'wasm-unsafe-eval' ...
```